A brief status email to outside counsel that asks only general questions can be the intended result rather than a flaw. It happens when the matter's context file, `matter.md`, contains little, since Claude is instructed not to make up specific questions without a basis for them. That rule comes from the `/oc-status` skill in litigation-legal, one of the plugins in Anthropic's claude-for-legal GitHub repository.